**Timeline: what happens to an Agent Skill during a Messages API request**

Following one Skill from setup to use shows when each part matters. An Agent Skill is a reusable, filesystem-based package of expertise for Claude.

**Before the request.** The Skill takes the form of a directory containing instructions, executable code, and reference materials, organized the way an onboarding guide for a new colleague would be. Claude can work with such a directory because it operates in a virtual machine that has filesystem access.

**When the developer builds the request.** Two things go into the Messages API call. Each Skill is listed in `container.skills` by its `type` and `skill_id`. The code execution tool must be included as well, since its container is where Skills run.

**At startup.** Claude loads the Skill's metadata, the discovery information in its YAML frontmatter, and includes it in the system prompt. This is Level 1, and it is always loaded. At this point the Skill's footprint in context is its name and its description, nothing more, so listing many Skills brings no context penalty.

**When the user's message is considered.** Claude matches the request against each Skill's `description` to determine whether to trigger it. The decision rests on that field, so the field has to explain both what the Skill does and when to use it.

**After that.** The remaining content comes in later stages, as it is needed. This staged loading is progressive disclosure: the three types of content that a Skill can hold each load at a different time instead of consuming context at the outset. Storing Skills on a filesystem is what makes the staging possible.